The rest-api skill of the Zoom plugin, found in Anthropic's knowledge-work-plugins repository, gives Claude an answer pattern for questions about migrating from the JWT app type to Server-to-Server OAuth. Claude is told first to explain that the Marketplace JWT app type is deprecated for the Zoom REST API. It is then told to show the token request and where to store and refresh tokens on the server side.